**`llama-index`, `llama-index-llms-anthropic` and `llama-index-embeddings-huggingface`**

These three Python packages are what the Claude Cookbook RouterQueryEngine notebook (March 1, 2024) installs with pip. `llama-index` provides LlamaIndex itself, `llama-index-llms-anthropic` is the Anthropic LLM integration that lets LlamaIndex use Claude, and `llama-index-embeddings-huggingface` is the HuggingFace embedding integration. The notebook runs one install command per package:

```
%pip install llama-index
%pip install llama-index-llms-anthropic
%pip install llama-index-embeddings-huggingface
```